**Open scripts outlast most stops**

Open scripts, in a Claude Managed Agents (beta) session with async tools, usually survive a stop of the agent's turn. After most stops they continue with no time limit. While they work, the thread's status remains `running`, and runtime accrues. Interrupting the agent ends them. The budget is handled differently from the other stops: at the budget, the server ends some of the scripts itself.